An analyst made a pie chart of connected-tool usage in Claude by team, and the slices add up to more than the company-wide figure. He suspects a bug in his code.

The overlap comes from how the Claude API's beta Get Connector Usage endpoint (`GET /v1/organizations/analytics/connectors`) handles `group_by[]=rbac_group_id`. It attributes a user to every role-based access control (RBAC) group they held at any point during each covered UTC day. Someone who belongs to two groups, or who switched groups at noon, is counted under both. The grouped rows are therefore not an exclusive partition and can sum above org-level totals. He should take the company total from an ungrouped request and show the groups side by side rather than as shares of a whole. The endpoint requires Claude Enterprise and an API key with the `read:analytics` scope.